A platform engineer named Tobias has inherited a script that handles objects marked `"type": "bundle_domain"`. Teammates have asked him why some outbound requests from their Claude Tag sessions go through while others are refused, and he suspects these objects are involved.

He is looking in the right place. In the beta Claude Tag endpoints of the Claude API, a Bundle Domain is a network rule of a Bundle. The rule either allows or blocks requests, and it applies in the sessions that can use that Bundle. The API's name for the object is `BetaClaudeTagBundleDomain`, and its `type` value is `"bundle_domain"`.

When Tobias reads one, `action` tells him whether matching requests pass or are refused, `match` tells him which requests are covered, and `bundle_id` names the Bundle that owns the rule. To alter one, he calls Update Bundle Domain: `POST /v1/organizations/claude_tag/bundles/{bundle_id}/domains/{domain_id}`.